For a budget memo, an engineer at a solar-installation scheduling company wants to quote how much two published prompts improve agents that consult a stronger model. She plans to write that the exact wording was benchmarked.

That would overstate it. Both prompts steer the advisor tool (beta, header `advisor-tool-2026-03-01`), in which an executor model calls a higher-intelligence advisor model. The roughly 7.5 percentage point coding gain for the Claude Haiku 4.5 coding block, and the roughly 7 to 10 point gain on under-calling tasks for the Opus checkpoint block, were measured on close variants. In both blocks, this read-only carve-out in the Hard rule (consult before the first state-changing action) was added after measurement:

```text
Read-only orientation commands (ls, cat, grep, find) are not state-changing.
```

The memo should also record the downsides: the Haiku block lost about 4 points on browse comprehension, and the Opus block was roughly flat on a mixed workload.